A job-board startup sells employers a $5 salary-benchmark report and assumes that capping the agent at $5 makes overspending impossible.

The cap is the `budget` of a Claude Managed Agents session. Its amount is in cents, so $5 is "500". It has to be set when the session is created, because it can't be added later.

With async tools, where scripts and their calls run alongside the agent, the budget isn't a hard ceiling. Once it's reached, new calls don't run. Scripts that are already open can continue, as can their open calls, and a call that you allow still runs. The session's list cost can therefore end up above the cap. To protect the margin, choose a budget somewhat under the true limit, and think twice before allowing a pending call on a session that is at its budget.